**Where does "remove a member from a workspace" live in the Claude API reference?**

I've been browsing for a while and can't spot it. Does it exist, and is it beta?

**Answer:** It exists, and it is listed as beta. The operation is called Delete Workspace Member, and the Claude API reference files it under the beta organization endpoints, then under workspaces, then under members. Searching for "delete" instead of "remove" matches its title.

The request path follows the same nesting of organization, workspace and member:

```
DELETE /v1/organizations/workspaces/{workspace_id}/members/{user_id}
```

Here `workspace_id` is the ID of the Workspace and `user_id` is the ID of the User you want taken out of it.